Ingrid, the IT generalist at a small architecture firm, has been asked whether Claude could put a project dashboard online for the partners. She wants to see the actual operations on offer, from making an app to checking on it after launch.

The marketplace listing for the Macaly Cloud plugin names 20 tools, the operations that the plugin makes available to Claude. Seven of them concern apps and deployment:

```
create_app
duplicate_app
preview_app
publish_app
connect_domain
get_deployment
get_logs
```

Several names line up with features that Macaly Cloud describes: creating an app from a description, previewing work during the build, publishing it online and connecting one's own domain. The listing gives the tools by name only, without parameters. For Ingrid, the list shows tools named for creation, duplication, preview, publishing, domains, deployments and logs.